**Briefing: what the Faraday connector can reach and how it signs in**

**Subject.** The Faraday connector in the Claude marketplace gives Claude natural-language control of an account on Faraday, a customer context platform. That control runs from initial configuration through deployment. Anyone using the connector needs a Faraday account (https://faraday.ai).

**Sign-in.** Authentication uses OAuth 2.0. The first time the connector is used, Claude opens a browser, where the user signs in to Faraday and authorizes access. Claude stores no API keys for this connector.

**Boundary.** According to the connector's listing, every tool operates only within the Faraday account that the user authenticates as. The listing also says that the tools work over Faraday's own first-party API. The account chosen at sign-in therefore determines what Claude can read and change.

**Reading and writing.** Tool names signal their effect:

- Read tools follow the patterns `list_*` and `get_*`. They return configuration and statistics.
- Write tools follow the patterns `create_*`, `update_*` and `delete_*`. They change the user's Faraday account.

**What reads contain.** Catalog and configuration reads return field metadata and counts. They do not return raw consumer records. A user who asks Claude to look through Faraday's consumer-data catalog gets metadata about fields and counts, and not records about individual consumers.

**Practical consequence.** A request to inspect an existing setup falls to the read tools, whereas a request to build or remove something calls on write tools and alters the authenticated account.